**Our company is on Claude Enterprise. I went looking in the Claude Console for the IP restriction setting. Wrong place?**

Wrong place, yes. A Claude Enterprise organization has its own IP allowlist (in beta), and it lives in claude.ai. Go to **Organization settings**, then **Organization and access**, or open claude.ai/admin-settings/organization#ip-allowlist directly.

There, turn on the **IP allowlist** toggle and click **Add IP range**. Enter one or more addresses or ranges separated by commas, press Enter, click **Save**, and confirm. Until you save, nothing changes.

Check your role before you start: the list can be changed by owners and primary owners only, and admins can't edit it. The list also applies to owners, so include the network you're connecting from.